Three task phrasings call for loading the inventory-reporting skill in Anthropic's StockPilot workshop materials: "weekly report", "Monday report" and "summarize inventory status". They appear in the `description` field of the skill's frontmatter, which also says what the skill holds, namely the structure and the data sources for the weekly inventory report. The `name` field of that same frontmatter, in the anthropics/cwc-workshops repository, reads `weekly-report`.